# `Windows PowerShell 5.1 ignores -Include and -Exclude in Get-ChildItem -LiteralPath`

This Claude Code message points at a PowerShell command that pairs `Get-ChildItem -LiteralPath` with the `-Include` or `-Exclude` parameter. As its text says, Windows PowerShell 5.1 ignores those two parameters in that combination. The fix is to ask Claude to filter with `Where-Object` instead of relying on `-Include` and `-Exclude`.